**`max_tokens: 0` during an async wait**

Setting `max_tokens: 0` on a repeated request keeps the prompt cache alive while your application waits for a slow async tool on the Claude Messages API. Send the previous request again, meaning the one that Claude answered with a call to the wait tool, before the cache expires, with this value:

```json
"max_tokens": 0
```

Without the repeat, a wait that lasts longer than the cache's lifetime loses the cache. Some requests can't use `max_tokens: 0`, so confirm that yours can before relying on it.